A Claude Enterprise organization that uses zero data retention (ZDR), even ZDR for Claude Code, can't report project spend by cost code with the beta tagging feature. The same holds for organizations with customer-managed encryption keys (CMEK), a HIPAA configuration, minimal data retention, data stored outside the US, or Claude Desktop routed through their own model provider. For eligible Enterprise organizations there is no switch to look for, since project tags are already on and getting started means creating a tag.